With `defer_loading`, a Claude API tool stays outside the system-prompt prefix, and prompt caching benefits from that. When the model finds a deferred tool through tool search, the definition is appended inline to the conversation history as a `tool_reference` block. Nothing in the prefix changes, so the cache is preserved. A conversation can open with a small cached set of always-loaded tools, pick up others as they are needed, and get the same cache hit on every turn.